An IT administrator, Grace, found that one Claude Code plugin conflicted with her company's build tooling. She posted a notice asking developers to avoid it, yet new hires kept spotting it while browsing for plugins and turning it on.

Organization policy in `managed-settings.json` is the right place to block it. Claude Code 2.1.85 (March 26, 2026) changed how such blocks behave: plugins blocked by organization policy could no longer be installed or enabled, and they were hidden from marketplace views. Once the plugin is blocked in `managed-settings.json`, developers on 2.1.85 or later don't see it in the marketplace, can't install it and can't enable it.

The same change explains a symptom on the developer side. If a plugin that a tutorial recommends is missing from the marketplace at work, the organization's policy may be blocking it.